**The `headersHelper not run` message**

`headersHelper not run` is a line Claude Code prints to stderr in a `claude -p` or SDK session, once per server, and it tells you how to grant trust. It concerns Model Context Protocol (MCP) servers in a project `.mcp.json` or at local scope whose `headersHelper`, a command that generates headers at connection time, is waiting on trust for the project folder. Until you trust that folder, Claude Code still connects such a server, but with its static `headers` alone.